**The role `id` in List Compliance Roles**

`id` is the role identifier on each role returned by the List Compliance Roles endpoint (`GET /v1/compliance/organizations/{org_uuid}/roles`) of the Claude Compliance API. Its type is string, and it is described as a tagged ID. An example value appears below, taken from a role named "Organization Admin":

```json
"id": "rbac_role_01SGBg3kEnZrdsVR2QmyJbvD"
```

It is separate from `name`, which holds the role's name.